An insurance software team plans to move its claims intake flow from direct Messages API calls to Managed Agents. The architect assumes that the company's reserved, prioritized capacity will carry over, and lists it as a benefit in the migration plan.

That line should come out. The reserved capacity is Priority Tier, one of the Claude API's service tiers, and service tiers are not available in Managed Agents. On the Claude API they are offered through the Messages API, on select models.

Any step of the intake flow that depends on prioritized handling therefore has to remain a Messages API call to the model version named in the commitment. There, requests use Priority Tier by default. The plan should also note that service tiers are legacy: commitments are no longer sold, and the company's own lasts until its contract end date.